The help desk at a labor department gets a burst of tickets: Claude Desktop is asking caseworkers to restart. An hour earlier Sam, an organization owner in Claude for government, had changed the model their new chats begin on.

That change explains the tickets. Sam edited **Default model** on a self-managed seat tier, the bundle of model access and spend limits that the organization created. Setting or changing a tier's **Default model** makes Claude Desktop prompt users on that tier who have the app open to restart. Changes to **Default model** and **Always start with the default model** reach users when Claude Desktop next refreshes its configuration, and a new default appears the next time they start the app. For the next tier he rolls out, Sam can avoid the prompt by setting **Default model** before its users first open Claude Desktop.